Claude for Manufacturing's `time-config.md` file says that the production day often begins at the start of first shift and not at midnight. Of the four shift and day questions that the onboarding time interview asks per site, it ranks this one as having the single most consequential answer, because the start of the production day decides which day every number belongs to.